The `/draft-offer` skill in Anthropic's HR plugin defines its output as a Markdown document. The title line carries the role and level, and five headings follow it in order:

```markdown
## Offer Letter Draft: [Role] — [Level]

### Compensation Package
### Terms
### Benefits Summary
### Offer Letter Text
### Notes for Hiring Manager
```

The bracketed items are placeholders for the position and seniority of the offer being drafted.